Samira runs a small agency that drafts product descriptions, and she is not sure how to phrase her request so that Claude does the right job on her test suite. The eval-audit-and-sweep skill, in Anthropic's anthropics/cwc-workshops repository, routes on what the user says. Requests such as "is my eval any good" or "review my eval" lead to Phase 1, the audit of the eval for reliability issues. Requests such as "which model should I use" or "what's the cheapest config that still passes" lead to Phase 2, the sweep over models and parameters that ends in a recommendation. Samira's concern is lowering cost while her descriptions still pass her checks, so asking for the cheapest config that still passes sends her to Phase 2.